**Q: I want to fix one line in the guide that `/legal-clinic:build-guide` made for our housing clinic. I assume it's stored in some internal format and I have to redo the whole interview?**

A: No, you can open it and change the line yourself. The build-guide skill in Anthropic's legal-clinic plugin (claude-for-legal repository) writes plain markdown, which can be edited by hand at any time, and direct editing is the suggested route for quick changes. The file is at this path, with your practice area as the filename:

```
~/.claude/plugins/config/claude-for-legal/legal-clinic/guides/<practice-area>.md
```

If the `guides/` directory did not exist when you first ran the command, the skill created it.